# Competitive Landscape Slides in the Pitch Agent's pitch-deck Skill

Anthropic's `anthropics/financial-services` GitHub repository includes a Pitch Agent plugin, and the plugin's pitch-deck skill carries a content mapping reference named `slide-templates.md`. The reference explains how source data is assigned to the parts of a pitch deck template. It describes typical slides and notes that a specific template may vary.

A competitive landscape slide typically centers on a comparison table in which the competitors are the columns. Some rows cover features or capabilities. Others hold financial metrics, namely revenue, growth and market share, if those figures are available. Key observations or positioning notes complete the slide.

The subject company, meaning the company being compared with its competitors, should be visually distinguished from them. The reference gives four examples of how: bold text, a different background color, a border, or placement in the rightmost column.

Four rules govern what goes into the table. Every competitor in the source data must be represented. Features are compared on consistent criteria. Financial figures come from the same or comparable time periods. The ✓ and × symbols are used consistently and accurately.

A template sometimes asks for more than the source data holds, such as a market share row for which no figures were supplied. The reference offers four options whenever a template requires more data than is available: flag the gap explicitly for user review, mark that part of the slide "Data not available" with an explanation, search for additional sources if appropriate, or recommend adjusting the template if the data doesn't exist. Its prohibition is direct: "Do not: Fabricate data or make unsupported estimates."